Appointing an owner of a Claude Enterprise organization, or demoting one, is done in claude.ai organization settings and not by script. The same holds for the other administrative roles, so `owner`, `membership_admin` and `primary_owner` can be neither granted nor changed programmatically, and either attempt gets a 400. What automation can do is set a non-administrative member's role to `user` or `managed`. The Admin API endpoint with these limits is the role update, `POST /v1/organizations/users/{user_id}`.